Exporting to a file is the way to share a Claude Desktop diagnostic report in a third-party (3P) deployment, and the export is reached through Help > Troubleshooting > Generate Diagnostic Report. This has applied since the release of 2026-11-03, v4.16336.0, which dropped the report's Send to Anthropic button.